Linking an AWS KMS key to a workspace on Claude Platform on AWS touches two resources, and the signed-in IAM principal needs rights for each. On the key, which becomes the workspace's customer-managed encryption key (CMEK), it must be able to describe, encrypt and decrypt: `kms:DescribeKey`, `kms:Encrypt` and `kms:Decrypt`. For the workspace, one of two actions is enough, `aws-external-anthropic:CreateWorkspace` or `aws-external-anthropic:UpdateWorkspace`.